# How Anthropic matches JWT claims in Workload Identity Federation

Workload Identity Federation on Claude Platform lets a workload exchange a JWT from its identity provider for a short-lived Anthropic access token. Two pieces of configuration govern the result: the registered issuer, which has an `issuer_url`, and the federation rule, which states what the token's claims must look like. Each claim has its own comparison.

The issuer claim, `iss`, must be identical to the registered `issuer_url`, byte for byte. Scheme, port and trailing slash all count. A registration of `https://idp.example.com/` does not accept a token whose `iss` is `https://idp.example.com`, because one differing character fails verification.

For the audience, the token's `aud` has to contain the rule's `audience` value exactly. An array-valued `aud` passes when one of its elements is an exact match.

Subjects allow a pattern. Anthropic compares `sub` with the rule's `subject_prefix`, respecting case. If `subject_prefix` ends in `*`, it is a prefix match, so `team-a:*` accepts `team-a:worker`. Without the trailing `*`, the comparison is exact despite the field's name, so `team-a:` would reject that same subject. A rule can also hold a `claims` map, and every key in it is checked against the top-level JWT claim of the same name.

Time claims come last. The `exp` value must lie in the future, while `nbf` and `iat` must lie in the past, all within a skew window of 30 seconds. A workload host whose clock has drifted can see Anthropic refuse a token that is correct in every other respect.